**Glossary: Output Consistency Terms for Prompting Claude**

**Abstract instruction.** A description of a format in words, such as "keep each profile short and organize it under headings." For consistent output from Claude, this is the weaker of the two ways to convey a format, because providing examples of the output you want is more effective.

**Constraining with examples.** A prompting technique in which the prompt contains a sample of the desired result for Claude to follow. If you must pick between describing a layout and showing it, show it.

**Stand-in item.** The placeholder subject of the sample. Anthropic's market-intelligence prompt fills one `<competitor>` block with a company called "Rival Inc". That company is not under analysis, and the block exists to display the structure.

**Target items.** The real subjects, which the prompt names after the sample. The market-intelligence prompt ends with this line:

```text
Now, analyze AcmeGiant and AcmeDataCo using this format.
```

One specimen therefore sets the pattern for two companies.

**Contextual consistency.** Agreement in what the answers say, as distinct from how they are laid out. Chatbots and knowledge bases are typical tasks that need it.

**Retrieval.** The technique for contextual consistency. It grounds Claude's responses in a fixed information set, such as a group of knowledge base entries, so that answers draw on the same material.

**Structured outputs.** The Claude Platform feature to use in place of these prompting techniques when you want JSON that follows a schema. The prompting techniques remain the option when you need more flexibility than a schema allows.